Claude for M365 benefits from having fewer files open at once. Close any files you are not working in, and when files are large, work in one at a time. Workbooks opened in the same instance of Excel share one Excel process. If Excel runs out of memory with several workbooks open, open Excel in a new instance.